**`cmek_key_unreachable`**

`cmek_key_unreachable` is a 503 error on Claude Platform meaning Anthropic couldn't reach the workspace's customer-managed encryption key (CMEK). Retrying the request is the first response. The message itself lists what to do if the error persists:

```text
The workspace's customer-managed encryption key could not be reached. Try again shortly. If this continues, check that the key is available in your key management service, or contact Anthropic support.
```